A canceled Message Batch, in Claude's Message Batches API for asynchronous Messages requests, might still hold partial results. These belong to the requests that were processed before cancellation. Requests that had not yet been sent to the model when the user canceled get the result type `canceled` and are not billed. Each result carries the `custom_id` of its request, which shows which request it belongs to.